Budget tokens for thinking when you switch Messages API code to Claude Opus 5.6 from Claude Sonnet 5, Claude Sonnet 5.5, or Claude Opus 4.1, 4.5, 4.6, 4.7, 4.8, or 5. Thinking counts toward `max_tokens`, and your parser should handle thinking blocks on each response. Suppose your interface shows the model's thinking, or the text between its tool calls. In that case, ask for summaries by setting `display`, spelled `Display` in the C# and Go SDKs and `display_` in Ruby.